"Building AI-fluent organizations", a resource on Claude Academy, names three levers that drive organizational transformation with AI. The first is the mindsets that people hold. The second is the AI-related skills that they can use on complex tasks. The third is the access that they have. The resource is part of the Claude Academy collection on building effective human-agent teams.